Sofia, a backend developer, notices that Claude Code in her terminal has skills and plugins that she had only used in the desktop app. Her administrator wants terminal setups to stay as they were.

For third-party (3P) deployments, Claude Desktop v20.24353.0 (2027-01-05) added Claude Desktop's skills and plugins to Claude Code 2.1.359 in the terminal, on the same cloud account or gateway. Without the Enterprise Admin Console, most remote connectors came along too.

To opt out, the administrator sets three keys in Claude Code's managed settings:

- `syncClaudeAiSkills` to `false`
- `syncClaudeAiPlugins` to `false`
- `disableClaudeAiConnectors` to `true`

If this is the organization's first managed setting, it can turn off other policies, so the administrator follows the guide "Add a key to Claude Code managed settings" in the docs.